**Q: I evaluate AI vendors for a living, so I'm curious: did Panorama test Claude against other models, or did it go on reputation?**

It tested. John Kennedy, formerly founder and CEO of Mesa (acquired by Panorama in 2023), said in Anthropic's case study: “Claude outperformed alternatives in our internal evaluations while meeting our strict security requirements.” The evaluations were Panorama's own, and the case study does not name the Claude model version or the alternatives. It gives two reasons for the K-12 education company's choice of Claude: performance quality, and robust security capabilities that it calls essential for handling sensitive student information.